**Is there a surcharge for very long prompts on the Claude API?**

Generally there is none: long-context requests are billed at standard pricing. The one exception is Claude Haiku 5.5, where prompts over 100,000 tokens cost more.

For example, a 300,000-token prompt sent to another Claude model whose context window can hold it is billed at that model's standard pricing. A prompt of 150,000 tokens sent to Claude Haiku 5.5 is past the 100,000-token threshold and costs more. If you run growing conversations on Claude Haiku 5.5, the token counting API can estimate a request before you send it, which tells you whether the prompt crosses that threshold.